The definition of the code execution tool in the Claude API has just two fields, `type` and `name`. This server-side tool, which lets Claude run code in a sandboxed container, requires no schema, so there is no `input_schema` to write as there is for a user-defined tool. The entry goes in the request's `tools` array:

```json
{
  "type": "code_execution_20260120",
  "name": "code_execution"
}
```